A regulatory affairs specialist at a small device company needs to work out which FDA route a new catheter might take, and she doesn't want conclusions built on whatever a web search happens to return. The clinical-trial-protocol skill in Anthropic's anthropics/healthcare GitHub repository, which generates clinical trial protocols for devices or drugs, addresses this with built-in FDA database access for regulatory pathway research. Its Step 1, the research step, draws on six FDA device and drug databases: 510(k), PMA, De Novo, Drugs@FDA, Orange Book and Purple Book. All of them are reached through direct FDA database URLs, with no generic web searches. The skill's README warns that its output is preliminary and does not constitute an official FDA or IRB determination or approval.